Two skills make up what is included in a Claude marketplace plugin for WorkOS integration work. Widget tasks, meaning the implementing, embedding, or debugging of a WorkOS Widget, go to `workos-widgets`. AuthKit setup and lookups of WorkOS docs URLs, terms, or dashboard fields go to `workos`. Both ship together in the plugin named WorkOS.